An operations director at a real estate investment manager has approval to give the firm's investment staff access to an AI assistant. Her worry is adoption. She wants to hear how another investment firm went about introducing it, and she prefers working examples to a description of features.

Anthropic's on-demand webinar "Claude for Investing Teams" includes both. It offers real demos along with what Anthropic calls "proven best practices on how to roll Claude out to investment teams at real firms like Apollo." Apollo is represented among the featured speakers by Victoria Yeow, a Private Equity Principal at the firm. She appears with Peter Nolan, Head of Asset & Wealth Management at Anthropic, and Jonathan Kim, Asset & Wealth Management GTM at Anthropic.

The director can watch the demos of deal screening, diligence, portfolio monitoring and reporting, then compare the adoption practices with her own rollout plan.